**I'm new to this and building a telehealth app in React Native with the Zoom Video SDK. Am I right that the Zoom Plugin's guidance wants me to be strict about camera and microphone access?**

Yes, that is correct. The Zoom Plugin, a partner-built Claude plugin in the anthropics/knowledge-work-plugins repository, treats telehealth and support apps as one scenario in the React Native reference of its Video SDK skill. Its instruction reads: "Apply strict camera/mic permission and consent handling." Consent is named alongside permissions, so the advice covers both. The scenario's other point describes how people connect, which is by joining secured sessions from mobile clients.